**Every firm I've worked at calculates customer lifetime value and acquisition cost a little differently. Which formulas does Anthropic's unit-economics skill use?**

The unit-economics skill, in the private-equity plugin of the anthropics/financial-services repository, defines CAC (Customer Acquisition Cost) as total sales and marketing spend divided by new customers acquired. LTV (Lifetime Value) is (ARPU × Gross Margin) / Churn Rate, where ARPU is average revenue per user. The CAC payback period is the number of months needed to recover acquisition cost. For the LTV:CAC ratio, the skill targets above 3x for healthy businesses. It also asks for blended and segmented views, with a breakdown by customer segment: enterprise, SMB (small and medium business) and mid-market.